The `X-Cma-Extension-Interface` header needs attention in self-hosted Claude Managed Agents only if your own authorization service (policy engine), or that service's proxy, checks it. In that case, have the check accept both versions. Do this before upgrading the servers to 0.20.0, alongside the settings change from `auth.server/authorizer@v1` to `auth.server/authorizer@v2` in the new release's settings.